Migma, an email marketing plugin for Claude, creates three kinds of email: campaigns, welcome series and transactional emails. Previews appear directly in the conversation. A user who wants something different has two options: ask for the changes in plain language, or open any email in Migma's visual editor and adjust it by hand.